**Key scanning before sharing a Claude Code mod**

When you share a mod with Claude's help in Claude Code, a scan for keys runs over the mod's files ahead of Claude opening them. A folder located outside the project is treated differently, in that Claude asks you before scanning it. Both steps were an improvement released on October 14, 2026, in Claude Code 2.1.300, and they are part of the built-in `plugin-authoring` skill.